**Telling the server which button was pressed**

A click on an action button in the email-agent demo (`claude-agent-sdk-demos` repository) has to let the server find the right operation. The demo's Actions Specification (v2) has the frontend identify it by two values, the action instance's ID and the session ID. For a payment reminder instance with ID `"act_abc123"` in session `"session_xyz"`, the request reads `{ type: "execute_action", instanceId: "act_abc123", sessionId: "session_xyz" }`. That execution request, sent from client to server at the moment of the click, is the `execute_action` message.